**I'm registering a Google Cloud KMS key with Claude Platform from Python. Is `key_name` just the short name I gave the key?**

No, `key_name` takes the full key resource name, the path that begins with `projects/`. To register it as an external key for a customer-managed encryption key (CMEK) setup through the Admin API, use provider `type` `"gcp"`:

```python
client = anthropic.Anthropic()

external_key = client.organization.external_keys.create(
    display_name="<friendly-name>",
    geo="us",
    provider_config={
        "type": "gcp",
        "key_name": "projects/<project-id>/locations/<region>/keyRings/<keyring-name>/cryptoKeys/<key-name>",
    },
)
```

The path includes the project ID, region, key ring name, and key name. The call needs an `org:admin` access token in `ANTHROPIC_AUTH_TOKEN`, with `ANTHROPIC_API_KEY` unset. Claude Models on Google Cloud (Anthropic managed) has separate CMEK setup steps.